**Two dials on an airport kiosk's retry**

An airport information kiosk calls claude-opus-5-6 on Claude Platform on AWS. After a refusal, travelers have already waited, so the developer wants to adjust both speed and effort on the second attempt.

Fallback credit, the Claude Platform beta in which a retry on a fallback model redeems a refusal's token, treats these settings differently. A retry can remove `speed: "fast"` but can never add it. If the first request had it, it may stay only where the fallback model has fast mode.

The top-level `output_config.effort` is more flexible: the retry can change, add or remove it on the Claude API, Claude Platform on AWS and Microsoft Foundry. That freedom ends if the token came from a message thread, or if the retry also has to leave out `thinking` or `output_config.task_budget`. The kiosk fits neither exception, so it can lower effort.